**Quick start path in the corporate-legal cold-start interview**

The quick start path is the short version of the setup interview in Anthropic's corporate-legal plugin (repository anthropics/claude-for-legal). On this path the cold-start-interview skill limits Claude to two things: Part 0, the opening block of questions covering role, practice setting and integrations, and the question of which modules are active. Claude then writes the plugin's config file, putting a `[DEFAULT]` marker on every other setting. The alternative is the full setup path, which runs the whole interview flow.